**Is the `name` in an Agent Skill's `SKILL.md` a display title? I'd like `Quarterly Budget Review`.**

It works more like a slug than a title. The `name` field in the YAML frontmatter accepts only lowercase letters, numbers and hyphens, so the capitals and spaces in your version are both disallowed, and underscores would be as well. Write it like this:

```markdown
---
name: quarterly-budget-review
description: Compares quarterly spending to budget. Use when the user asks for a budget review.
---
```

Three further limits apply to `name`. The maximum length is 64 characters, XML tags are not permitted, and the value can't contain the reserved words `anthropic` or `claude`. A name such as `claude-budget-review` uses valid characters but still fails because of the reserved word.